**Q: So when Claude totals up a pile of expenses from my tools, it has to read every line and add them in its head, doesn't it? That makes me nervous about accuracy.**

It doesn't have to. With Programmatic Tool Calling (PTC) in the Claude API, Claude writes code that calls your tools in the code execution environment and hands arithmetic and aggregation to Python. In the Claude Cookbook expense example (November 24, 2025), `claude-sonnet-4-6` delegated the sums to Python code instead of mentally tracking dozens of expenses with complex metadata. That reduced the load on the model, ensured precise calculations, and kept irrelevant metadata such as receipt URLs and merchant locations out of the model's context entirely.